**Helping MCP by reading other people's proposals**

Someone who wants to support the Model Context Protocol (MCP) but has no change of their own to submit can read what others have proposed and give feedback. Only members of the `modelcontextprotocol` GitHub organization can open pull requests on the specification repository, yet anyone may comment on one. The project names two things to review in this way: draft pull requests against the specification, and open SEPs, short for Specification Enhancement Proposals.